**My understanding is that self-serve HIPAA setup works for Claude's API as well as Claude Enterprise, but that some features are left out. Correct?**

Yes on both counts. The self-serve HIPAA configuration flow, in which an eligible admin accepts the Business Associate Agreement (BAA), downloads the implementation guide and enables the configuration, exists in Claude Enterprise and in the Claude Platform (API). Coverage is partial. Anthropic's changelog puts it this way: "Not every feature is covered, so check the lists in the Help Center and the API docs." Those two places are where to confirm whether a given feature is included. The HIPAA configuration can't be turned off after it is enabled.